**A finished server call stays, a client call goes**

Before refusing partway through a Claude API stream, a model may have run a server tool to completion and also asked the application to run one of its own tools. After a fallback model finishes the turn, the completed server call belongs in the history along with its result, while the client call is dropped and never answered with a `tool_result`. A server call lacking a result is dropped too. Server-side fallback (beta) applies this to `server_tool_use` and `tool_use` blocks before the last `fallback` block.